**Keeping hiring templates attached across many roles**

Someone who opens roles often wants the same templates and instructions on hand each time. In Claude Cowork, a single intake uses a working folder such as `Hiring / Senior-PM-Growth`. For regular hiring, the step to take is one level up: start from the parent Hiring folder and create a Cowork project from it, so the templates and instructions remain attached.